**Authenticating Claude `count_tokens` requests on cloud platforms**

The beta `count_tokens` endpoint counts the tokens in a Claude Message without creating it. Each cloud platform that offers it proves the caller's identity in its own way, and three mechanisms cover Amazon Bedrock, Claude Platform on AWS, Google Cloud (Anthropic managed) and Microsoft Foundry.

The first mechanism is AWS SigV4, in which the request is signed with AWS credentials for a named region and service. For Amazon Bedrock, the curl options are:

```bash
--aws-sigv4 "aws:amz:$AWS_REGION:bedrock-mantle" \
--user "$AWS_ACCESS_KEY_ID:$AWS_SECRET_ACCESS_KEY" \
-H "x-amz-security-token: $AWS_SESSION_TOKEN"
```

Claude Platform on AWS supplies the same key pair and session token, names a different service, and adds a workspace header:

```bash
--aws-sigv4 "aws:amz:$AWS_REGION:aws-external-anthropic" \
--user "$AWS_ACCESS_KEY_ID:$AWS_SECRET_ACCESS_KEY" \
-H "x-amz-security-token: $AWS_SESSION_TOKEN" \
-H "anthropic-workspace-id: $ANTHROPIC_AWS_WORKSPACE_ID"
```

The service name therefore identifies the platform: `bedrock-mantle` means Amazon Bedrock and `aws-external-anthropic` means Claude Platform on AWS. Of these two requests, only the Claude Platform on AWS one carries `anthropic-workspace-id`.

A bearer token is the second mechanism, used on Google Cloud (Anthropic managed). The shell obtains it from `gcloud` and places it in the `Authorization` header:

```bash
-H "Authorization: Bearer $(gcloud auth application-default print-access-token)"
```

The third is a key in a dedicated header. Microsoft Foundry requests, sent to `https://$ANTHROPIC_FOUNDRY_RESOURCE.services.ai.azure.com/anthropic/v1/messages/count_tokens`, name that header `api-key`:

```bash
-H "api-key: $ANTHROPIC_FOUNDRY_API_KEY"
```